**Annotated example: a text note and a PDF in one cited Claude request (Python)**

A request to the Claude Messages API can hold several `document` blocks of different types. The citations feature, which reports the passage supporting each claim, recognizes plain text, PDF and custom content. This example uses the first two and places both directly in the message.

```python
import base64
import pathlib
import anthropic

client = anthropic.Anthropic()

pdf_base64 = base64.standard_b64encode(
    pathlib.Path("/path/to/document.pdf").read_bytes()
).decode()

response = client.messages.create(
    model="claude-opus-5-6",
    max_tokens=1024,
    messages=[{
        "role": "user",
        "content": [
            {
                "type": "document",
                "source": {
                    "type": "text",
                    "media_type": "text/plain",
                    "data": "The launch moved to May. Pricing is unchanged.",
                },
                "title": "Team note",
                "context": "Written after the planning call",
                "citations": {"enabled": True},
            },
            {
                "type": "document",
                "source": {
                    "type": "base64",
                    "media_type": "application/pdf",
                    "data": pdf_base64,
                },
                "title": "Launch plan",
                "citations": {"enabled": True},
            },
            {"type": "text", "text": "Where do the note and the plan disagree?"},
        ],
    }],
)
```

**The note.** Inline plain text uses a `text` source with the media type `text/plain`, and the words themselves go in `data`. The `context` string is passed to the model but is not cited from.

**The plan.** The PDF's bytes are encoded with `base64.standard_b64encode` and turned into a string with `.decode()`. Its source type is `base64` and its media type is `application/pdf`.

**Telling the citations apart.** Document blocks are indexed from 0, so `document_index` is 0 for the note and 1 for the plan. Citations of the note are `char_location` objects, and those of the plan are `page_location` objects.

**Alternatives.** Either document could be uploaded through the Files API and referenced by `file_id`. The PDF could also be given as a URL.